**When Claude Tag runs into a spend limit, do people just get a shortened answer without knowing it?**

No. Work that would exceed a spend limit is declined, not silently truncated. A spend limit is the cap on how much of your organization's usage balance Claude Tag can draw each billing period.

A user blocked by a limit can request more usage from their admin in Slack. The notification the admin receives names the cause of the block: either the usage balance or the limit. That distinction tells the admin what to fix, since setting a limit doesn't fund the balance. Limits are changed at `claude.ai/admin-settings/usage/claude-tag`.